**Q: How does design-space-explore deliver its documents? I'd be happy with just a file on disk, honestly.**

A file alone isn't allowed. The `design-space-explore` skill in the Claude for Manufacturing plugin tells Claude to print every document it produces in the reply, in full. Saving a copy as well is fine, as Word or Excel and never `.txt`, but a file instead of the reply is not. The person reads the reply, and a document only on disk "has been neither seen nor checked." Other output rules apply too. A record handed to another skill is saved and summarised, never pasted as raw YAML. The name on an approval is asked for, never taken from the account. These rules follow `shared/replies.md`.